Product behavior in Claude for Government is set in levels: every level takes the one above as its starting point, and the tenant and its organizations all work from an identical page. An administrator who wants to know which level a change will affect checks the scope bar at the top. That page, opened from Settings in the web portal, is called Config.